`client.Beta.Sessions.Retrieve(session.ID)` returns a Claude Managed Agents session (beta) in the C# SDK, and its `Status` property gives the session's status. The companion call for past events is `client.Beta.Sessions.Events.List`, whose result is paged with `Paginate()`. History items carry the same `.Value` types as events that arrive on the live stream, such as `BetaManagedAgentsAgentMessageEvent`.

```csharp
var status = (await client.Beta.Sessions.Retrieve(session.ID)).Status;
var history = (await client.Beta.Sessions.Events.List(session.ID)).Paginate();
```